A legal operations manager has just finished the first-run interview for her team's employment law plugin. She wants to know where the answers went, and whether the team is now stuck with them.

In the Employment Counsel Plugin (`employment-legal`), part of Anthropic's claude-for-legal repository on GitHub, that configuration is called the practice profile. It is a single file:

```
~/.claude/plugins/config/claude-for-legal/employment-legal/CLAUDE.md
```

The plugin's README says the profile "isn't static" and that it improves as the plugin is used, so the first interview is a starting point rather than a final setting. The README also says the configuration stored at this path survives plugin updates, which means she does not lose it when a newer version of the plugin is installed.